In some deployments of the browser toolset in Anthropic's beta Messages API, the browser executor cannot read the caller's filesystem. For that case, the harness stages the files and the upload refers to them through `document_ids`. Files that sit on the browser executor's own filesystem are named by file path through `paths` instead. Either array, when supplied, must contain a minimum of 1 item. Both belong to the input of the `file_upload` tool.

```json
{
  "target": {"type": "ref", "ref": "ref_7"},
  "document_ids": ["example_staged_file"]
}
```